The Oak National Academy connector, which links Claude to Oak's teaching resources for England's national curriculum, makes several kinds of content available. Its marketplace listing names keywords, common misconceptions, prior knowledge requirements, high-quality explanations, quiz questions and cross-phase topics, and it ends the list with "and more", so these six kinds are examples and not the whole set.